Host `example.com`, port `443`, the methods `GET`, `HEAD` and `OPTIONS`, and the path pattern `^/docs(/|$)` make up the `match` values of a sample Claude Tag network rule, whose `condition` is `null`. The rule's `action` is `{"type": "allow"}` and its `read_only` field is `false`. This sample is the Bundle Domain shown in the 200 response of the Claude API's beta Get Bundle Domain endpoint, which retrieves one network rule of a Bundle.